**Set `ANTHROPIC_LOG=debug` hoping for OpenTelemetry spans. Wrong switch?**

*Anthropic Java SDK. I want one span per Claude API request.*

Wrong switch, yes. `ANTHROPIC_LOG` is the environment variable for the SDK's logging: `info` enables it and `debug` makes it more verbose.

Tracing has a different condition. Your application needs to register an OpenTelemetry tracer provider, the component that supplies tracers in an OpenTelemetry setup. When one is registered, the Anthropic Java SDK emits a span for each request that it sends, which is the granularity you asked for. Sending those spans on to your observability platform is covered in Anthropic's guide "Set up OpenTelemetry with the Anthropic SDK".